**Q: I assumed the meeting agenda from Anthropic's client-review skill sticks to markets and returns and skips the client's personal situation. Am I wrong?**

Yes, the agenda has a part devoted to exactly that. The client-review skill, in the meeting-prep-agent plugin of the anthropics/financial-services GitHub repository, allots 5-10 min of its meeting agenda to planning updates. That part covers four topics. One is life changes, for which the skill lists job, health, family, home and education. The others are whether income needs are changing, updates to the tax situation, and estate planning updates. Planning updates come fourth on the five-part agenda, after the allocation review and before the action items.